**What the user is told before the calculator starts**

Ahead of the power calculation, the user learns what is about to happen: the required sample size per arm will be computed, it will be adjusted for the expected dropout rate, detailed assumptions will be generated for the statistical section, and the results will be stored in `waypoints/02_sample_size_calculation.json`. Showing this message first, and only then launching the sample size calculator script, is an instruction to Claude in Step 4 of the clinical-trial-protocol skill from anthropics/healthcare.